# Troubleshooting model gateway calls from self-hosted Claude Managed Agents

These entries concern a self-hosted Claude Managed Agents server that sends model calls to a model gateway through `inference.provider: gateway`.

## Replies don't arrive as the model produces them

Look at `inference.gateway.format`, the request format that the gateway accepts: `bedrock-invoke`, `anthropic-messages`, or `vertex-raw-predict`. The default of `inference.gateway.streaming` depends on it. Only `anthropic-messages` streams by default. For the other two, set the option to `true` in the file or through `CMA_INFERENCE__GATEWAY__STREAMING`.

## The gateway sees a different path after streaming is turned on

This is expected for two formats. A streamed `bedrock-invoke` call goes to the configured URL plus `-with-response-stream`. A streamed `vertex-raw-predict` call swaps `:rawPredict` for `:streamRawPredict`. Confirm that the gateway serves those addresses, and don't write `:streamRawPredict` into `inference.gateway.url`, which must keep `:rawPredict`.

## The server refuses freshly issued tokens

With the `oauth_exchange` credential supplier, which uses short-lived tokens, compare their lifetime with `inference.credentials.renew_before`. The default is `90s`. The server drops a cached token that long ahead of expiry and gets another for the next model call. It also refuses any token whose validity is shorter than the value, so a 60-second token fails under the default. Lower the setting below the lifetime of your tokens.

## Tokens are replaced earlier than the `exp` claim suggests

Renewal always happens `renew_before` ahead of expiry, but the expiry may also be earlier than you assume. When the server exchanges an assertion at an OAuth token endpoint, `inference.credentials.exchange.expiry` determines how it reads the lifetime. Its default, `expires_in`, takes whichever comes first: the response's `expires_in` or the token's `exp` claim. Setting `jwt_exp` makes the server consult only `exp`.